Launch day is approaching at a regional hospital supplier, and Beatriz plans to switch on every AI tool for all 600 employees at once, then fine-tune dollar amounts later if the bill looks odd.

With Claude Enterprise, the order should be reversed. Surface access, meaning who can use which product, is the first gate on consumption and comes before token-level limits. Giving everyone Claude Code and Claude Cowork on day one is the fastest way to generate unexpected consumption, since both use tokens at a significantly higher rate than standard chat.

Beatriz should roll out those higher-intensity surfaces in waves, starting with the teams most likely to use them productively. Role-based access controls make this practical: she assigns custom roles to groups to grant each surface. The roles apply only to members whose organization role is Custom, while members on the built-in User role keep everything enabled org-wide.